**Chrome DevTools MCP: A Live Browser for a Coding Agent**

Chrome DevTools is a plugin in the Claude marketplace, listed under the identifier `chrome-devtools-mcp`. Its purpose is to let a coding agent, meaning an AI assistant that works on software tasks, control and inspect a live Chrome browser directly. The agent can act on the pages in that browser and examine what happens in them.

The plugin, also called Chrome DevTools MCP, supplies 29 tools. They fall into four areas:

1. Browser automation
2. Performance profiling
3. Network analysis
4. Debugging

According to its marketplace listing, the plugin gives Claude "full DevTools capabilities" and does so through two underlying technologies, Puppeteer and the Chrome DevTools Protocol.

The first of the four areas, browser automation, covers the control half of the plugin's purpose. Tools exist for clicking, typing, filling forms, uploading files, navigating pages and handling dialogs. With these, Claude carries out interactions in the browser itself. The other three areas cover the inspection half, where Claude gathers information about how a page performs, which requests it makes and which errors it reports.

For work that is lighter than profiling or debugging, Chrome DevTools MCP has a slim mode. The listing describes slim mode as available "for lighter, basic browser tasks."